HubSpot, Dropbox, PagerDuty, Mixpanel, Semrush and Apollo.io can accept sign-ins that Claude issues for current organization members, and so can Amplitude, Atlassian, Datadog, Figma, Granola, Linear, Notion and Supabase. A connector can't use this method unless its provider has added support for it. These 14 connectors are included in the beta of Claude-issued auth, one of two identity sources under Enterprise-managed auth on Claude's Team and Enterprise plans.